**When one lead becomes three records**

A Contact, an Account and a Deal are what a prospect becomes when it stops being an open lead in Zoho CRM. The step that produces these three records also takes the original lead out of the open lead pool. Zoho's process for this is lead conversion, and this account of it comes from Anthropic's Small Business plugin, whose shared CRM-of-record reference in the knowledge-work-plugins GitHub repository tells the plugin's skills how each connected CRM models leads.